Lucía's monitoring script retries every failed connection to a weather-data MCP server five times. For one address the attempts never succeed and only delay the alert. The MCP Inspector CLI separates these failures with two exit codes.

Exit `4` means the server was unreachable because of DNS, a refused connection, a timeout or `fetch failed`. It also covers a Server Card, the JSON description of a remote server passed with `--server-card`, that couldn't be fetched (`server_card_unavailable`).

Exit `12` (`fetch_refused`) means the CLI's destination guard refused a URL: a link-local or cloud-metadata address, a scheme other than http(s), or a redirect it won't follow. Unlike `4`, this failure repeats on retry.

Lucía keeps her retry loop for `4` and stops immediately on `12`, where the URL or redirect needs attention.